Repository skills, stored under `.claude/skills/` in a GitHub repository mounted on a Claude Managed Agents session, are the choice when a skill belongs with the code. Typical cases are build and test conventions, review checklists, deploy runbooks, and anything that a pull request should change together with the source code. Whoever clones the repository, human or agent, gets the same instructions. Discovery is part of the beta and requires an `anthropic_cloud` environment.